Transformation notes written by the code-modernization plugin sit inside `modernized/` and end up committed, so a secret copied into them would be committed too. For that reason Claude is instructed to mask anything in the notes that looks like a credential and to avoid credential-bearing line ranges entirely when choosing code to display. The display in question is a two-column view of a single representative behavior, old code beside new, which Step 4 of `modernize-transform` produces with this command:

```
diff -y --width=160 <(sed -n '<lines>p' <legacy file>) <target file>
```